Cox Automotive tailors solutions for car shoppers, auto manufacturers, dealers, lenders and fleets. Anthropic's case study of the company, a Claude customer, says that it is fueled by first-party data and fed by 2.3 billion online interactions a year. Its portfolio of brands includes Autotrader, Kelley Blue Book, Manheim, vAuto, Dealertrack, NextGear Capital, CentralDispatch and FleetNet America.